Kwame teaches a weekend workshop on Python MCP servers and is reusing a screenshot from the Claude Academy course "Building with the Claude API". It shows the browser testing tool before the server has started, and he wants to caption each field correctly.

The screenshot is the dashboard of version 1 of the MCP Inspector, which ships with the Python MCP SDK. Before connecting, it shows the transport type (STDIO in this example), the command (`uv` in this example), a "Connect" button and the status "Disconnected". Clicking "Connect" starts the MCP server.

His caption should flag the version. Students who run `mcp dev mcp_server.py` today get version 2, which needs Node.js 22.19 or later, and they turn on the switch on the server's card instead of clicking "Connect".